Teachers using a quiz-building terminal program stare at a blinking cursor while an agent reads their lesson notes. Several have closed the window, assuming it froze. The Java developer wants them to see what the agent says and which tool it is using.

Two event types in the Claude Managed Agents session stream supply that. An agent-message event holds content blocks, and `block.text()` is an optional value that is printed when present. A tool-use event gives the tool's name through `name()`.

```java
for (var event : stream) {
    if (event.isAgentMessage()) {
        event.asAgentMessage().content().forEach(block -> block.text().ifPresent(textBlock -> System.out.print(textBlock.text())));
    } else if (event.isAgentToolUse()) {
        System.out.println("\n[Using tool: " + event.asAgentToolUse().name() + "]");
    }
}
```

The `stream` variable comes from `client.beta().sessions().events().streamStreaming(session.id())`, opened before the user message is sent so that early output is not missed. This `for` form needs Anthropic Java SDK 3.3.0 or newer.